A technology reporter is writing about how quickly programmers get up to speed when they work with AI tools. She wants a quotation from someone at a company that builds on Claude, worded exactly and credited to the right person.

Guy Gur-Ari, Chief Scientist at Augment Code, provides one in Anthropic's article on the key benefits of agentic coding: "Tasks that would take weeks for a developer to learn can now be completed in a day or two." Augment Code uses Claude on Google Cloud's Vertex AI. The article places the quotation in its discussion of faster development timelines, next to Augment Code's report of one enterprise customer finishing a project in two weeks that its CTO estimated at four to eight months with traditional development.